**Rewriting tunnel commands for a non-default install name**

Say a Claude Enterprise MCP tunnel on Kubernetes was installed under the name `team-tunnel`. Its rollout check then reads:

```bash
kubectl -n team-tunnel rollout status deployment/team-tunnel
```

The Helm name in its Helm commands changes the same way, and so does every other step and command for that install. The string being replaced is `mcp-tunnel`, which a default install uses as its Helm name, its namespace and its deployment name.